Research preview, Google Cloud availability and plain availability are the three situations a developer meets when seeking quicker output from Claude. `claude-opus-5` (Claude Opus 5) is the research preview case. `claude-opus-5-6` (Claude Opus 5.6) is the Google Cloud case, covering both the Anthropic managed and Google managed versions of Claude Models on Google Cloud. The other three models, `claude-opus-5-5` (Claude Opus 5.5), `claude-fable-5-2` (Claude Fable 5.2) and `claude-mythos-5-2` (Claude Mythos 5.2), are simply available. Together these five make up the supported models for fast mode.